The mail administrator at a community college tells a developer that the campus relay takes messages from approved machines with no login. The developer's draft for the course-catalog agents still carries `username: mailer` from an example, and she considers leaving it as a harmless placeholder.

It isn't harmless. On a self-hosted Claude Managed Agents server, `mail.username` and `mail.password` are optional, and having neither is a valid setup. Having exactly one is not: the server then can't send email, and in cases defined by the risk detection settings it doesn't start either.

She deletes the line and sets no `CMA_MAIL__PASSWORD`, leaving the three required settings:

```yaml
mail:
  host: smtp.example.com
  from: cma-server@example.com
  recipients:
    - alerts@example.com
```

The relay still has to offer STARTTLS with a certificate that her server trusts.